**Finding the uncached baseline and the final run**

The final run behind "Putting it all together" in the Claude Cookbooks latency cookbook kept the same `desk_agent` loop rules, though the authors' own client measured its seconds, network time included; it is stored in `results/race.jsonl`. For the baseline run with no caching, where `caching` reads `"off"`, the file to open is `results/baseline.jsonl`. Three tasks from that uncached baseline, laid out as `baseline_task()` returns them, appear in `results/examples.jsonl`.